A pull request for a pharmacy-shelf stocking tool appends fresh configuration blocks for alert email to the end of two files, and a reviewer has to decide whether that is safe. The tool's agents run on self-hosted Claude Managed Agents, with Docker Compose in testing and Kubernetes in production.

Appending is risky in both places, and the failures look different. A settings file with two `console` sections stops the server from starting, so if a `console` section exists, `url` is added inside it rather than in a new one.

On Kubernetes the mistake is silent. Helm keeps only the last of two blocks with the same name and shows no error, so a second `server` block would displace the first. The `mail` and `console` settings belong under `config` in the existing `server` block.